**The Errors tab in the `/plugin` panel**

In Claude Code, typing `/plugin` inside a running session opens an interactive panel, and its **Errors** tab is the list of load failures. One string you can find there is `Marketplace "claude-plugins-official" not found`. It shows up in the tab when a plugin listed in your settings names a marketplace (a catalog that Claude Code installs plugins from) that you haven't added. For the official marketplace, add it with:

```text
/plugin marketplace add anthropics/claude-plugins-official
```